**Where does Anthropic say how much the various Claude API cost-cutting techniques save in practice, and which model I should try first?**

Both answers are on Anthropic's Cost Optimization page. It holds the current measured expectations for cost levers (the techniques that lower spend, such as prompt caching, batch processing, effort and model choice) and the recommendation for which model to start with. Per-model figures change with each model release, so read the page at the time you size a change. Fetch the Pricing page alongside it, because that one supplies the per-model rates and multipliers. Treat the measured expectations as directional: they come from Anthropic's published runs and are not guarantees, so validate a saving on your own workload.